**curl for Claude token counting on Google Cloud (Google managed)**

Google Cloud (Google managed) accepts Claude Token Count API calls from curl in the pattern below. The command posts JSON to the `count-tokens:rawPredict` URL, authenticates with a gcloud access token, and puts the API version, the model and the messages in the body. It counts input tokens for `claude-opus-5-5` without creating a Message.

```bash
curl https://aiplatform.googleapis.com/v1/projects/$ANTHROPIC_VERTEX_PROJECT_ID/locations/global/publishers/anthropic/models/count-tokens:rawPredict \
    -H 'Content-Type: application/json' \
    -H "Authorization: Bearer $(gcloud auth application-default print-access-token)" \
    -d '{"anthropic_version": "2026-10-21", "model": "claude-opus-5-5", "messages": [{"content": "Hello, world", "role": "user"}]}'
```